Eval grading methods are the ways of turning a model's output into a score. The Claude Cookbook recipe "Building evals" (March 3, 2024) names three common ones. Code-based grading relies on standard code such as string matching. Human grading has a person compare the output to the golden answer, meaning the reference answer. Model-based grading gives the job to Claude through a grader prompt written for it.